# Worked example: tracing URLs through a TypeScript URL policy

The browser toolset in the Anthropic TypeScript SDK (beta) accepts a URL policy, a function you write that vets `navigate` URLs. Suppose `claude-opus-5-6` drives `MyBrowser`, your subclass of `BetaAbstractBrowserToolset20260801`, over a `backend` that operates the browser.

```typescript
import { type BetaURLContext, ToolError } from "@anthropic-ai/sdk/helpers/beta/toolsets";

const ALLOWED_HOSTS = ["example.com", "iana.org"];
const SCHEME_PREFIX = /^[a-z][a-z0-9+.-]*:/i;

// An example, not a production policy.
function isAllowed(url: string): boolean {
  if (url.toLowerCase() === "about:blank") {
    return true;
  }
  const withScheme = SCHEME_PREFIX.test(url) ? url : `https://${url}`;
  const parsed = URL.parse(withScheme.replaceAll("\\", "/"));
  const host = parsed?.hostname ?? "";
  const listed = ALLOWED_HOSTS.some((name) => host === name || host.endsWith(`.${name}`));
  return (parsed?.protocol === "http:" || parsed?.protocol === "https:") && listed;
}

function urlPolicy(ctx: BetaURLContext, url: string): void {
  if (!isAllowed(url)) {
    throw new ToolError(`blocked: ${url} is not on an allowed host`);
  }
}

const browser = new MyBrowser(backend, { urlPolicy });
```

Each time, the SDK passes the call's context and the URL as Claude wrote it, before your `navigate` runs.

- `about:blank` is allowed by the first test.
- `example.com` has no scheme, gains `https://`, and matches a listed host.
- `https://www.iana.org` is allowed as a subdomain.
- `https://other.test\@example.com` is refused. The backslash becomes `/`, as a browser reads it in a web URL, so the host is `other.test`.
- `view-source:https://example.com` is refused because of its scheme.

The scheme test matters because the SDK performs none. Refusing `javascript:`, `view-source:`, `data:`, `file:`, and any other unintended scheme is the driver's job, and `http` with `https` is enough for most drivers.

Changing the last line changes the outcome for every URL. `{ urlPolicy: null }` refuses each `navigate` to a URL, which guards against a `null` read from configuration, and Python's `url_policy=None` matches it. `{ urlPolicy: undefined }` leaves the option unset, so no URL is checked.